**We have one service in PHP and another in Ruby. I assumed the Claude message thread helper uses `send` in both. Is that right?**

Only in PHP. The Ruby SDK names the method `send_message`. Both SDKs create the helper with a `thread` method on the beta messages resource. In PHP, with arguments elided:

```php
$client->beta->messages->thread(...)
$thread->send([...])
```

And in Ruby:

```ruby
client.beta.messages.thread(...)
thread.send_message({...})
```

The helper wraps message threads, a beta Messages API feature that stores a conversation on the server for a short time so that later requests include only new messages. You need PHP SDK 1.2.0 or later and Ruby SDK 2.2.0 or later. Apart from the method names, the two helpers behave alike.